A plan that isolates teams in separate Claude workspaces usually depends on two mechanisms: workspace roles and API keys. A support team with limited access depends on them, and so does a data science team that holds its own keys. Those mechanisms do not behave the same way on every platform, so the target platform needs checking before the structure is designed. The two platforms where roles and keys work differently are Claude Platform on AWS and Claude Models on Google Cloud (Anthropic managed).